**Raising the design bar in a prompt**

When a webpage from Claude needs a stronger design, the wording of the request is the thing to change. Comparing the goal to a "premium SaaS product" or a "top-tier consulting report" sets a quality benchmark. Writing "approach this as a senior designer would" casts Claude as a domain expert. Having Claude score its draft against demanding standards and revise it adds self-review. Benchmarks, expert framing and grade-and-refine requests are all prompting techniques for improving Claude's design output.